Checking whether tickets are available, what they cost and the quality of the view, all in real time, is what one Claude marketplace listing offers to people looking for live events. That listing belongs to StubHub. Beyond live availability, pricing and view quality, it says the experience includes an assistant that remembers the user's preferences.